**Request path under `--web`**

Under `--web`, `ant beta:sessions connect` (`ant` CLI 1.32.0 or later) sits between the browser and the API. The page that displays the Claude Managed Agents session sends its requests to the local `ant` process and to nothing else, and that process makes the API requests. Your credentials therefore stay in the CLI and are never passed to the browser page.